Noor built a Rust client for a weather server whose alerts tool is meant to describe its output as a list. Her client always ends up on the older protocol version, and the server cannot offer it that list-shaped description.

The cause is how she opened the session. In `rmcp`, the Rust SDK for the Model Context Protocol (MCP), the `serve` method alone performs only the legacy handshake. Under that handshake a server cannot offer features of the 2026-07-28 revision, such as an `outputSchema` (a tool's result schema) rooted in an array, which the `get_alerts` tool uses.

The Rust MCP client tutorial calls `serve_with_lifecycle` on its `ClientConfig` instead, passing the child-process transport:

```rust
let session = config
    .serve_with_lifecycle(
        process,
        ClientLifecycleMode::Auto {
            preferred_versions: vec![ProtocolVersion::V_2026_07_28],
            legacy_version: Some(ProtocolVersion::V_2025_11_25),
        },
    )
    .await?;
```

`Auto` probes `server/discover` and keeps the 2025-11-25 `initialize` handshake as its fallback.